**Getting a call count alongside cost**

Breaking the legacy Claude Enterprise per-user cost report down by `cost_type` or `token_type` removes the request count, since a count cannot be attributed to individual components. The ungrouped response from `/v1/organizations/analytics/user_cost_report` still contains it. Sandbox and code-execution rows, which surface with `product: null`, measure something different: execution spans, not HTTP calls. Elsewhere the number is the API requests covered by the row, and the field holding it is `requests`.